**Q: I'm writing an MCP client. The user hit "Submit" on an elicitation prompt. What do I send back, and does it always include data?**

Send `action: "accept"`, which in MCP elicitation (2026-07-28 specification) signals that the user explicitly approved and submitted, for example by clicking "Submit", "OK" or "Confirm". Whether data comes along depends on the mode. In form mode, where the server asked for structured input, `content` holds the submitted values and they match the requested schema:

```json
{"action": "accept", "content": {"propertyName": "value", "anotherProperty": 42}}
```

In URL mode, where the server directs the user to an external URL, omit `content`:

```json
{"action": "accept"}
```

A URL mode accept records the user's consent to the interaction. It does not mean that the out-of-band interaction has completed.